**The top-level `bin/` ban and allowed path characters**

A top-level `bin/` directory cannot hold any file in a plugin or version uploaded through the Plugins API, which serves Claude Enterprise organizations; executables go in another directory. Every path must be relative, free of `..`, and built only from letters, digits, spaces, and `_ . - / ( ) ,`. Paths must also be distinct beyond letter case, Unicode normalization, and trailing dots or spaces, which is why `Read.md` and `read.md` cannot both be included.